If a person in a Claude chat conversation sees a form with some of its fields missing, or the form is refused altogether, the field count is one thing to check. Claude can respond in either way when a remote MCP server's schema defines more than 64 fields. That number is the fields-per-form limit for chat in MCP elicitation, the part of the Model Context Protocol (version 2026-07-28) that lets a server ask for input while a tool call runs.